**I configured headers on my plugin entry, and my server redirects the download to another domain. I assumed the headers follow the redirect. Do they?**

They don't. When Claude Code downloads a hosted file and a redirect sends the request to a different origin, that request carries none of the headers you configured. This holds for both kinds of hosted download: a `marketplace.json` catalog that users added by URL, and a plugin zip from an `archive` source. It also covers headers set in either place, on the marketplace source or on the plugin entry.

If the server at the second origin expects those headers, it won't receive them on the redirected request, so plan your hosting with that in mind.